**`TitledSingleSelectEnumSchema`**

`TitledSingleSelectEnumSchema` covers single-choice enums whose values each carry a display name. In the JSON meta-schema proposed by SEP-1330, the Model Context Protocol (MCP) proposal created 2025-08-11, its required list is:

```json
"required": ["type", "anyOf"]
```

`type` is fixed to `"string"`, and `anyOf` is the array of titled options. The optional properties are `title` and `description`, both strings, and the definition sets `additionalProperties: false`. The TypeScript-independent example schema elsewhere in the same SEP lists its options under `oneOf`, so implementers should check the current MCP specification, which is authoritative.